**Reasons a plugin version has no scan result**

An empty scan result on a Claude Enterprise plugin version means the version was never scanned. It may predate the day the organization switched scanning on in claude.ai, or it may be one of the versions that claude.ai exempts. The setting may also be off, and it is not offered at all to organizations using zero data retention or customer-managed encryption keys. In the Plugins API, this state appears as a `null` value in `content_scan`, the field that otherwise holds the content scanning result.